`omit`, in the `anthropic` Python SDK 1.x, removes an HTTP header from the merged set of headers. It finds its target by a case-insensitive name match. A header that was set as `X-Team` is therefore removed when `omit` is applied to `x-team`, `X-TEAM` or `X-Team`. The matching is the same one that 1.x uses when a later header entry replaces an earlier entry of the same name.